**A setting that opens but won't save**

Marguerite coordinates tools for a newsroom. She can open the page that controls how Claude behaves in their Slack, but when she changes one option, an error appears:

> You don't have permission to change this setting. Your previous setting is unchanged.

This is a Claude Tag error. Claude Tag is the Claude app in Slack, and the message can appear at `claude.ai/admin-settings/claude-tag` or on the **Admin** tab of a channel's Configure page. It means her role lets her open the Claude Tag settings but doesn't include permission to change that particular one. Her attempt didn't alter anything, since the earlier value stays in place. The fix is to ask an Owner of her Claude organization to make the change.